`max_uses`, when added to a Messages API web fetch tool definition, sets a ceiling on the fetches Claude makes in a single turn. Omitting it leaves the number unlimited, as no default exists. Failed fetches are counted like successful ones. One case behaves differently: with Resumable Messages, which are in beta, a turn resumed with a resumption token has the ceiling applied to each request separately, so the turn as a whole can make more than `max_uses` calls.

```json
{
  "type": "web_fetch_20250910",
  "name": "web_fetch",
  "max_uses": 10
}
```